# Reading a Claude API Stream on the Wire

A client that calls the Claude API over raw HTTP, without an SDK, receives a streamed response as Server-Sent Events (SSE). Each event has two lines: an `event:` line naming it, and a `data:` line holding a JSON object. The `type` field of that object repeats the event name, so a parser can dispatch on either one. A short text reply looks like this:

```
event: message_start
data: {"type":"message_start","message":{"id":"msg_...","type":"message",...}}

event: content_block_start
data: {"type":"content_block_start","index":0,"content_block":{"type":"text","text":""}}

event: content_block_delta
data: {"type":"content_block_delta","index":0,"delta":{"type":"text_delta","text":"Hello"}}

event: content_block_stop
data: {"type":"content_block_stop","index":0}

event: message_delta
data: {"type":"message_delta","delta":{"stop_reason":"end_turn"},"usage":{"output_tokens":12}}

event: message_stop
data: {"type":"message_stop"}
```

The six event types nest. Message-level events sit on the outside, with `message_start` first and `message_delta` and `message_stop` last. Between them run the events of a content block, which is one piece of the reply such as a run of text: `content_block_start`, then `content_block_delta`, then `content_block_stop`.

The opening event, `message_start`, wraps the message metadata in a `message` object, and the message id (`msg_...`) is found there. The block events each carry an `index` that identifies their block. A text block begins with an empty `text` string, and its closing event holds nothing but the type and the index. The words themselves therefore come from the events in between: each `content_block_delta` has a `delta` whose type is `text_delta` and whose `text` field holds the new fragment, here `"Hello"`. A longer reply repeats the delta event for each chunk.